Treating every idle status as the end of a Claude Managed Agents turn is a mistake in a Go event loop, because one kind of idle means the session is waiting on you. The loop has to inspect the stop reason first and leave only when the session is not asking for anything. In the Anthropic Go SDK's beta API, that test is `event.StopReason.Type != "requires_action"` on `anthropic.BetaManagedAgentsSessionStatusIdleEvent`.

```go
events:
for stream.Next() {
    current := stream.Current()
    switch event := current.AsAny().(type) {
    case anthropic.BetaManagedAgentsSessionStatusIdleEvent:
        if event.StopReason.Type != "requires_action" { // requires_action: waiting on you, keep streaming
            break events
        }
    }
}
```